"How Claude Code works in large codebases: Best practices and where to start" is an Anthropic article dated May 14, 2026. It belongs to "Claude Code at scale," a series that was new at the time and covers best practices for engineering organizations building with Claude Code at enterprise scale. Its opening claim is that the most successful Claude Code deployments have a set of recognizable patterns in common, and that these patterns appear across configurations, tooling and org structure.